A developer who wants a Claude Managed Agents session to have a particular skill (a package of domain expertise that loads on demand) might look for a setting on the session. Attaching is done one level up, on the agent. To give an agent spreadsheet expertise, for example, you add an entry for the `xlsx` skill to the agent definition at creation time. The place for that entry is the `skills` array accepted by `client.beta.agents.create()`.